# Porting a desktop driver from Python to TypeScript

A driver is the class you write so that Claude's computer use tool can operate your desktop. Anthropic's Python and TypeScript SDKs both provide the beta base class `BetaAbstractComputerToolset20260801`, so a port keeps its structure and changes a few spellings.

| Item | Python | TypeScript |
| --- | --- | --- |
| Base class, result and context types | `anthropic.tools.computer` | `@anthropic-ai/sdk/helpers/beta/toolsets` |
| Input types | `anthropic.types.beta` | `@anthropic-ai/sdk/resources/beta` |
| Typing tool | `type` | `type_` |
| Screenshot result | `BetaScreenshotResult(data=data, media_type="image/png")` | `{ data, mediaType: "image/png" }` |
| Repeat default for `key` | `input.repeat or 1` | `input.repeat ?? 1` |

The TypeScript helper module exports the class along with `BetaComputerToolsetOptions`, `BetaScreenshotResult`, `BetaComputerCursorPositionResult` and `BetaToolsetCallContext`. Where Python forwards `**options`, the TypeScript constructor hands a `BetaComputerToolsetOptions` object to `super(options)`.

Each tool becomes a `protected override async` method with the parameters `(ctx: BetaToolsetCallContext, input)`. Do not turn tools into arrow-function fields; they must be methods. Below, `display` is your own wrapper around whatever controls the desktop:

```typescript
protected override async screenshot(
  ctx: BetaToolsetCallContext,
  input: BetaComputerScreenshotInput
): Promise<BetaScreenshotResult> {
  return { data: await this.display.pngBase64(), mediaType: "image/png" };
}

protected override async type_(
  ctx: BetaToolsetCallContext,
  input: BetaComputerTypeInput
): Promise<void> {
  await this.display.type(input.text);
}
```

`cursor_position` resolves to `{ x, y }`. Actions such as `left_click` and `key` resolve to `Promise<void>`, and after a `left_click` Claude reads "Clicked."

Notice that `screenshot` still declares an input type. It is one of four tools whose input carries no fields, together with `cursor_position`, `left_mouse_down` and `left_mouse_up`, and their types live in the same module as every other input type.